Nadia coordinates shifts at a veterinary clinic, and her nephew is building her a small bot for Zoom Team Chat. She wants staff to type their availability straight into the bot's message, and he wonders whether a chat message can gather answers at all, and where those answers would go.

The team-chat skill of the partner-built Zoom plugin, in the GitHub repository anthropics/knowledge-work-plugins, covers this in its form-submissions example for the Zoom Chatbot API. It explains that forms inside cards can collect user input, so the bot's card can hold the fields that staff fill in. The submissions arrive via webhook, a call that Zoom makes to the app, so his code needs to receive that webhook to see what each person entered.